**A conversation: a Go developer takes over a Ruby service that calls the Claude API**

*"In Go I unwrap one error and switch on the status. Is Ruby the same?"*

No. The Anthropic Go SDK returns a single `*anthropic.Error` for all non-2xx responses, which you unwrap with `errors.As` before branching on `StatusCode`. Go and Rust are the two SDKs that do not use a catch chain. Ruby has one class per status, rescued from specific to general:

```ruby
begin
  # call the Claude API
rescue Anthropic::Errors::NotFoundError => e
  # 404, e.g. bad model ID
rescue Anthropic::Errors::RateLimitError => e
  # 429, back off and retry
rescue Anthropic::Errors::APIStatusError => e
  # remaining status errors
end
```

Java, C# and PHP use the same order of not-found, rate-limit and base class. Their final clauses name `AnthropicServiceException`, `AnthropicApiException` and `APIStatusException` respectively.

*"Can I shorten that to `Anthropic::RateLimitError`?"*

That bare name is wrong. Ruby keeps the classes under `Anthropic::Errors::*`, and PHP likewise uses a dedicated namespace, `Anthropic\Core\Exceptions\*`. Java's package is `com.anthropic.errors.*`. The short prefixes belong to Python (`anthropic.*`) and TypeScript (`Anthropic.*`).

*"I want to log rejected requests separately. Which classes do I add?"*

Insert `Anthropic::Errors::BadRequestError` for a 400 and `Anthropic::Errors::UnprocessableEntityError` for a 422 above the `APIStatusError` clause. A 400 can come from malformed JSON or a missing `model`, `max_tokens` or `messages`. Python and TypeScript share those two class names. In Java and PHP they are `BadRequestException` and `UnprocessableEntityException`, and in C# they are `AnthropicBadRequestException` and `AnthropicUnprocessableEntityException`.